**Q: I assumed `validate-hook-schema.sh` in the plugin-dev toolkit takes my hook's shell script as its argument. Is that right?**

No, it takes the configuration file. `validate-hook-schema.sh`, one of the hook-development utility scripts in the plugin-dev toolkit (anthropics/claude-plugins-official repository), validates `hooks.json` files for correct structure and common issues. You pass it the path to that JSON file:

```bash
./validate-hook-schema.sh path/to/hooks.json
```

From inside a plugin directory, the README's example looks like this:

```bash
cd my-plugin
./validate-hook-schema.sh hooks/hooks.json
```

For the shell script that implements a Claude Code hook, the toolkit has two other tools: `hook-linter.sh` checks it for best-practice violations, and `test-hook.sh` runs it with sample input.